**How does estate-and-tax-brief structure its data gathering under the hood?**

The skill, in Anthropic's Claude for Financial Advisors plugin, tells Claude to hand the reads of Steps 1 through 4 to `claude-for-financial-advisors:source-extract` subagents, each of which queries one system. All are dispatched in a single message, with one `Agent(claude-for-financial-advisors:source-extract)` call per read. Each call runs in the foreground, with `run_in_background: false`, so that every result comes back inside the same turn. The reads are one for the CRM, one for the estate plan and one for the tax look-back (both from the estate platform, Wealth.com), and one for each connected custodian, portfolio or alts platform. They can run at the same time because they share no state.